**Programmatic Tool Calling keeps raw tool data out of context**

Programmatic Tool Calling (PTC) on the Claude API lets Claude write code that calls tools inside the code execution environment and trims the results before they reach the model. In the Claude Cookbook's expense example (November 24, 2025, `claude-sonnet-4-6`), the code fetched Q3 expenses for 8 engineering team members from a mock API and processed the records itself. Only a short printed summary came back, naming the 3 employees whose travel totals passed the $5,000 standard budget:

```
ENG001: Alice Chen - $9177.88
ENG003: Carol White - $6483.49
ENG007: Grace Taylor - $5289.35
```